**Am I right that Mem's Claude integration lists trashing a note and deleting a note as separate tools?**

Correct. Mem, the AI notebook in the Claude Marketplace, lists `trash_note` and `delete_note` as two different tools, along with `restore_note`. They belong to a set of eight note tools that the integration provides to Claude:

- `list_notes`
- `create_note`
- `search_notes`
- `get_note`
- `update_note`
- `trash_note`
- `restore_note`
- `delete_note`

Going by their names, the other five handle listing, creating, searching, retrieving and updating notes. You do not need to name these tools yourself, since Mem's listing says you can work with your notebook simply by asking Claude.